**What can I actually do with skill versions through the Claude API?**

The beta Skill Versions API on the Claude platform, documented at platform.claude.com/docs/en/api/beta/skills/versions, has five operations, all under the path `/v1/skills/{skill_id}/versions`. They are Create Skill Version, List Skill Versions, Download Skill Version Content, Get Skill Version and Delete Skill Version. Create and List use that path as it stands, while the other three add a `{version}` segment to pick out one version.

```
POST   /v1/skills/{skill_id}/versions
GET    /v1/skills/{skill_id}/versions
GET    /v1/skills/{skill_id}/versions/{version}/content
GET    /v1/skills/{skill_id}/versions/{version}
DELETE /v1/skills/{skill_id}/versions/{version}
```